**`tool_use` marks client tool calls**

`tool_use` is the Claude Messages API `stop_reason` returned whenever Claude stops to call a client tool, meaning a tool that the developer's own code runs. Such a stop is never reported as `pause_turn`. That second value belongs to a different event: the server-side loop that runs server tools, such as web search, has reached its iteration limit. A handler for `tool_use` runs the tool and returns the result.